`sshConfigs` puts named, ready-made SSH connections in the Claude Desktop environment picker. On a device that has moved from a managed profile or registry policy to an Enterprise Admin Console organization, the connections come from two places together: the console and Claude Code's managed settings on the device. The connections from the old profile or its bootstrap server no longer apply. At a launch, the console's connections are missing until the app downloads the console's configuration.